# Interview question: "Can you predict an agent's cost from the model's tier?"

This question suits candidates who will build on the Claude API. A strong answer says that tier alone is insufficient and supports the point with Anthropic's measurements.

**Model answer.** "I would compare cost per solved task, because price, token volume, effort level and architecture all move it.

"Price can beat volume. In the SWE-bench Pro coding upgrade measurements, Claude Sonnet 5 spends more tokens on each task than Claude Sonnet 4.6 and saves money anyway, since its lower per-token price more than covers the difference.

"Volume does not always grow with model size. On the 478-problem SWE-bench Pro subset, Claude Opus 5.5 at `low` effort wrote a little over half as many output tokens as Claude Sonnet 5.5 at its default, and made a little over a third of its prompt cache reads.

"One model can land on both sides of its predecessor. On that subset, priced as a customer is billed, Claude Opus 5 at default effort solved 12 more points of tasks than Claude Opus 4.8 and cost 21% more per solved task. At `low` it still outscored Claude Opus 4.8's default, for about 30% of the cost per solved task. The Claude Opus 4.8 baseline is one run at shipped defaults.

"Adding a second model can lower the bill. On 10 BrowseComp browsing problems that Claude Fable 5 reliably solved alone, a Claude Fable 5 orchestrator delegating to one Claude Sonnet 5 worker averaged $6.45 USD per run versus $11.99 USD, and $12 versus $33 USD at the 90th percentile."

**Follow-up to listen for.** The candidate should add that the delegated BrowseComp figures have a measurement band of about 20% and come from the runs that selected the problems.